**I'm wiring up a call that triggers a deployment on the Claude API, and I can't remember the beta flag or the version date. What values should I copy?**

The reference examples for the beta Run Deployment Now endpoint (`POST /v1/deployments/{deployment_id}/run`) use these two header lines:

```
anthropic-version: 2026-10-21
anthropic-beta: managed-agents-2026-04-01
```

Both values are the same in all three examples: the one for `api.anthropic.com`, the one for Claude Platform on AWS, and the one for Google Cloud (Anthropic managed). Note that the two dates differ. The version header carries `2026-10-21`, while the beta name ends in `2026-04-01`.